A developer who wants a categorized list of the classes in the Zoom Video SDK for Linux, each paired with a short description, can find one in the anthropics/knowledge-work-plugins repository on GitHub. The list credits https://marketplacefront.zoom.us/sdk/custom/linux/ as its origin and sorts the classes into groups that include Virtual Devices, Senders, Streaming and File Transfer. It is the Linux API reference, `linux-reference.md`, which belongs to the video-sdk skill of the Zoom plugin, a partner-built plugin for Claude.